**Channel resource versus workspace resource in Claude Tag Terraform**

> I figured both resources create things from scratch. So the workspace one hooks up a new Slack workspace?

The workspace resource, `anthropic_beta_claude_tag_slack_workspace`, is for a workspace that is already set up, for instance one an organization owner connected, and it manages that workspace's settings. The channel resource goes further: `anthropic_beta_claude_tag_slack_channel` can set a channel up in Claude Tag (Claude in Slack) as well as manage its settings.

One hazard applies to both. If the channel or workspace is already set up, the first apply clears stored settings absent from `settings`, with no way to restore them. Both resources call the Claude Tag API, a beta for Claude Enterprise organizations only.